After one eval pass each, five Claude configurations for a browser-automation shopping agent sit in a table, sorted by score. The top three are a point or two apart, and the developer is about to name a winner.

A single run of a model × effort cell (one model at one effort level) does not support that ranking. Sampling alone can swing one pass by several points, so the run's score serves only as pass/fail evidence against the quality floor.

What one run does report honestly is per-case telemetry: realized thinking tokens, output tokens and tool rounds. The developer replaces the sorted score column with a pass/fail column and adds those three measures. The table then shows which passing configurations think less, write less and use fewer tool rounds, without claiming that a small score gap means better quality.